**Briefing: Windsor.ai for E-commerce**

**What it is.** The Claude marketplace lists a plugin called Windsor.ai for E-commerce. It works through Windsor.ai so that users can report on their stores, marketplaces and shopping feeds from Claude, and update them from there too.

**Platforms.** Coverage extends to Google Merchant Center, Klaviyo, BigCommerce, WooCommerce, Amazon Seller Central and Shopify.

**Setup.** A skill named `ecommerce-get-started` takes the user from setup to a first answer. That involves a sign-in to the Windsor.ai e-commerce MCP (Model Context Protocol) server, and connecting or reconnecting platforms such as Shopify, Amazon Seller Central, WooCommerce, BigCommerce and Klaviyo.

**Reporting.** Performance across all six platforms is the subject of `ecommerce-insights`, a skill that can report, rank, compare and trend it.

**Changes.** The plugin is not limited to reporting. Its listing says that it can update Amazon listings and prices, update WooCommerce, and update Shopify products and inventory. The same list includes fulfilling orders, managing collections and tags, and creating and ending discounts. The skill for such work is `ecommerce-manage`, which makes confirmed changes on five named platforms: Shopify, Amazon Seller Central, WooCommerce, Klaviyo and Google Merchant Center. Fulfilling orders and updating Shopify products and inventory are among the examples in its description.